**Checklist: what the host application owns around `MerchantAgent`**

In Anthropic's `commerce-agents` repository, `merchant_agent_runtime` runs the merchant agent's turn loop on the Messages API, and a host application wraps it. Several duties fall to the host.

- **Writing the approval mark.** Every merchant write is staged until a person approves it, and the mark of approval is host code writing `state.approved_change_ids`, where `state` is the session's `MerchantSessionState`. This gate lives in the `merchant_agent` and `commerce_common` packages, along with fencing, provenance, guardrails and memory validation. `docs/safety.md` lists the gates.

- **Catching API and stream errors.** These propagate out of `stream_turn`, so the host catches them and emits an `error` event, as `examples/demo_common/host.py` does. Three other failures need no such handling, because the turn itself ends with an `error` event carrying a plain notice: a turn the model declines, a turn past the context window, and a turn that showed nothing.

- **Storing the conversation again after compaction.** A model before 5.5 gets a different loop that compacts a long `messages` list. A nonzero `results_cleared` on `turn_complete` tells the host to store the whole list again. The same loop puts the context in a second system block, forces grounding reads, includes the staging reminder, and ends a turn on its chips (`round_closes_turn` in `commerce_common/turn.py`).

- **Serving memory routes.** A portal that has its own routes for memory reads and deletes through `agent.memory.store`; `agent.memory` is a `MemoryRuntime`.

- **Supplying extensions.** A deployment's additions are appended through `extra_presentation_tools` and `extra_delegates`.